For Claude Enterprise, handing over an AWS KMS key is done in claude.ai. The sequence opens with **Add key**, a **Display name** and the **AWS KMS** option; a checkbox about having read the CMEK documentation comes before **Continue**. Pasting the ARN and clicking **Add** completes an irreversible change, since the organization's customer-managed encryption key (CMEK) can't be removed or replaced. All of this sits in **Encryption keys** at https://claude.ai/admin-settings/data-privacy-controls, the **Data and privacy** page of **Organization settings**.